The diagnostics reference of the ad-manager skill, part of Anthropic's Small Business plugin, holds that seasonality matters more than small business owners expect. Its example is heating and air conditioning: "An HVAC account in a July heat wave is not the same account in October." The skill therefore tells Claude to compare ad results to the same weeks last year when that data exists, and to say so when it does not.